**`linked_organization_spend_limit_reached` with a positive balance**

`402 linked_organization_spend_limit_reached` doesn't imply that the customer's credit balance is zero. In Claude Platform linked billing (beta), where your Claude API requests are billed to a customer's Claude organization, some credits can't pay for those requests. A balance above $0 USD can therefore still get the error. Timing is another factor: a purchase can take some time to apply, so a request soon after it may be refused too. In that case, try again later.